**`z.enum()` and `"enum"` in custom tool schemas**

`z.enum()` is the Zod function that limits a TypeScript custom tool parameter in the Claude Agent SDK to a fixed set of values. Its Python counterpart is the JSON Schema `"enum"` constraint. Python's simple dict schema, which maps names to types like `{"latitude": float}`, doesn't support enums, so the `@tool` decorator must be given a full JSON Schema dict instead.

```typescript
unit_type: z.enum(["length", "temperature", "weight"]).describe("Category of unit")
```

```python
"unit_type": {
    "type": "string",
    "enum": ["length", "temperature", "weight"],
    "description": "Category of unit",
}
```